Background hooks listed in a self-hosted runner host's `settings.json` run even if a project lists the same hook, as of Claude Code 2.1.345. A hook should therefore appear in one place only, or it can run twice. That release also changed log lines that alerts may match. The strings to look for are below, the first of them logged when a runner exits:

```
account workload drained
RefreshToken call:
IssueSessionToken call:
```